After an hour of scanning environment variables and client properties, the developer of a car-wash loyalty app still has not found the switch she expected. Her .NET service writes promotional messages with Claude, and she wants it on a more recent revision of the Claude API.

With the Anthropic C# SDK, the way forward is a package upgrade. Requests use the API version (the revision of the Claude API, such as `2026-10-21`) that was current when the installed major version of the SDK was released, so a newer one arrives by moving to a new major version. To get `2026-10-21`, she raises the `Anthropic` package reference to 13.0.0, the first release to use it. Under the SemVer conventions the package generally follows, a major release can carry incompatible changes, so she works through Anthropic's guide "Migrating to API version 2026-10-21".